A technical writer helping a colleague release an MCP server has drafted several paragraphs of promotional copy. She plans to paste all of it into the free-text parts of the server's public listing.

That plan may run into a limit. The listing goes to the MCP Registry, the official metadata repository for publicly accessible MCP servers, which is in preview and stores each server's metadata in the standardized `server.json` format. As one of its spam prevention mechanisms, the MCP Registry applies strict character limits and regex validation (pattern checks on the text) to free-form fields, in order to prevent abuse. The writer should keep free-form text short enough to fit the limits and in a form that passes validation. These checks work alongside namespace authentication and manual takedown by the maintainers.